`kubectl -n mcp-tunnel delete job mcp-tunnel-setup` removes the setup Job that a failed Helm install of an MCP tunnel leaves in the cluster. MCP tunnels on Claude Platform are in research preview. The Job is a pre-install hook, and Helm doesn't manage hook resources, which is why the deletion is a manual step. Run it after uninstalling the release and before trying the install again:

```bash
helm uninstall mcp-tunnel -n mcp-tunnel
kubectl -n mcp-tunnel delete job mcp-tunnel-setup
```